**Troubleshooting: errors with a Google Cloud identity in Claude Tag**

A Google Cloud identity lets Claude call Google Cloud with a short-lived token instead of a service account key. It is connected under **Cloud roles** on the **Federated agent access** page, by an organization Owner or an admin with full Claude Tag management permission. The first two problems below appear while connecting, and the third appears when Claude makes a request.

**The dialog says a connection "already covers" a host "in this bundle".**
*Cause:* the bundle you chose holds another Google Cloud connection with the same host under **Allowed hosts**. Claude would never use the new connection for that host.
*Fix:* remove the shared host, or choose another bundle.

**The Workload identity provider or Service account to act as value is rejected.**
*Cause:* the value doesn't match the form that the field describes. Two mistakes account for most cases: the resource name carries the project ID where the project number belongs, or the service account is a default one.
*Fix:* compare the value with the field's description, replace the project ID with the project number, and enter a service account that isn't a default one.

**Claude reports HTTP 403 and the reason starts with this text:**

```text
request blocked: federated connections work only in agent sessions
```

*Cause:* the request came from a personal session, such as a direct message with `@Claude`. A personal session runs under a person's own account, and federated connections such as a Google Cloud identity work only in agent sessions.
*Fix:* start a new thread in a Slack channel where the connection applies and run the test there.